Many sessions can share one definition in Claude Managed Agents, because the agent that holds it is reusable and versioned. The two values that sessions cite, `agent.id` and `agent.version`, come from the object returned by `client.beta.agents.create` in the Ruby SDK's beta namespace. That call receives a `name:`, a `model:` Symbol such as `:"claude-opus-5-6"`, a `tools:` array, and the system prompt under `system_:` with its trailing underscore. Run it during setup, outside the request path, and store the ID.

```ruby
agent = client.beta.agents.create(
  name: "Coding Assistant",
  model: :"claude-opus-5-6",
  system_: "You are a helpful coding assistant.",
  tools: [{
    type: "agent_toolset_20260401",
    configs: [{name: "web_fetch", enabled: false}, {name: "web_search", enabled: false}]
  }]
)
puts agent.id
puts agent.version
```